**A colleague added host rules to our Claude Tag Bundle in claude.ai. Will my Python script see them, and can it clean them up?**

It will see them. Listing a Bundle's domain entries (its allow and block rules for hosts) includes those added in claude.ai, but some can be read-only entries that the API can't update or delete.

```python
client = anthropic.Anthropic()

domains = client.beta.organization.claude_tag.bundles.domains.list(
    "capp_011CZkZjLP1cWxj5EtMmdgbq"
)

for domain in domains:
    print(domain.id, domain.match.hosts)
```

Results are paginated, newest first, and the loop fetches further pages automatically. Hosts that credentials allow are absent from this list, so an audit also has to read the Bundle's credentials. The Claude Tag API is in beta and available only to Claude Enterprise organizations.